**Does every Claude API customer get Access Transparency? And if we do get it, can we pause it with an API call during a noisy week?**

No on both counts. Access Transparency, which records human views of your retained data by Anthropic employees in the Compliance API Activity Feed, is offered to eligible customers only. To learn whether your organization qualifies, read your contract terms or ask your Anthropic account representative. As for pausing, your organization can't turn Access Transparency off through the API, and the Claude Console doesn't let you turn it off either. A script or an admin working in the Console therefore has no way to disable it for a week.